Monitoring for a subtitle translation service has a single alert for half-delivered commands, and it fires only on transport errors. Some truncated commands slip past it because their streams finish without any error.

The service streams strict tool calls from the Claude API on `claude-opus-5-6`, with `strict: true` keeping inputs to their JSON Schema. When such a call ends unfinished, the stream can close in three ways:

- with `stop_reason: "schema_enforcement_failed"`
- with an early stop such as `max_tokens`
- with an `error` event

Watching for the `error` event covers only one of the three, so the alert should read the stop reason as well. In every case the unfinished `tool_use` block stays open with no `content_block_stop` event and should not go into the next request. Calls are safe to run only after `message_stop` with stop reason `tool_use`.